Suppose an application wants the agent in a Claude Managed Agents session on Amazon Bedrock to summarize claim 2291. It posts a JSON body to the Send Events endpoint (beta), wrapping the instruction in a block of type `text`, placing that block in `content`, and putting the resulting event in `events`:

```json
{
  "events": [
    {
      "content": [
        {
          "text": "Summarize claim 2291.",
          "type": "text"
        }
      ],
      "type": "user.message"
    }
  ]
}
```

What marks the event as a message from the user is its `type` value, `user.message`.